**Twelve tiny gaps left in my eval failures, none covered yet. Can't I just run more rounds and knock them off one at a time?**

You can, but it is the slow route. The normal loop for hill-climbing a Claude-powered app makes one change per round and reruns the eval, and its analyzer picks the worst failure bucket first, so small buckets keep losing out. For a long tail like yours, where each dimension costs two or fewer failures and has no coverage in the artifact being tuned, use a breadth pass: write minimal coverage for every uncovered dimension in parallel and apply it all together. That single round covers more ground than the serial loop will cover in ten.